**Which Claude Code model on Google Cloud requires sharing prompts with Anthropic**

At least 30 days is the retention period for prompts and responses that a Google Cloud project shares with Anthropic under the data sharing requirement on Agent Platform, formerly Vertex AI. A project avoids the requirement only when Anthropic or Google has confirmed that it can use the model with zero data retention. For Claude Code users this matters by default, since the requirement applies to the default Opus model, Claude Opus 5.6, which is classed as a Covered Model.